**I assume `ando-build-mini-app` can rework a miniapp we already have and isn't limited to new ones. Correct?**

Correct. The `ando-build-mini-app` skill, included in the Ando plugin on the Claude marketplace, both builds and refines Ando miniapps. A miniapp here is made for a team workflow, and the examples in Ando's listing are triage, structured input, and a shared interactive view. The skill is meant for designing a miniapp, validating it, and publishing it to the intended audience. A team with an existing triage miniapp could therefore use it for refinement, and a team starting with nothing could use it to get from design to publication.